**Q: Budgeting compute for the three-arm preserved-thinking validation. Three full eval passes, right?**

Two. Arm 1, the baseline, is your harness as it is today, and it takes the score your eval has already produced, so there is no new run to pay for. New runs are needed only for Arm 2 (the unchanged harness with `drop_block`, which drops invalidated thinking blocks instead of erroring) and Arm 3 (the fixed harness with `drop_block`). One condition applies to the reused score: it's a clean baseline only if those earlier runs got no 400s from the Claude API's preserved-thinking check. That check, on models such as Claude Fable 5.1 and Claude Haiku 5.5, requires replayed thinking blocks to match the conversation that produced them.